**Naming Claude Code's model setting from the environment**

When the model setting for Claude Code should come from the environment, the variable to set is `ANTHROPIC_MODEL`, which takes the setting's name. A separate variable, `ANTHROPIC_DEFAULT_MODEL` (v2.1.236 or later), covers the model that new sessions start on by default. In Windows PowerShell, the assignment prints nothing on success, and echoing the variable in the same shell confirms it. Replace the placeholder with the name you want.

```powershell
$env:ANTHROPIC_MODEL = "your-model-setting"
echo $env:ANTHROPIC_MODEL
claude
```